**Briefing: what Anthropic's financial services guide says about running agents inside an institution**

**Subject.** Five points from the chapter "Better together: How Anthropic and AWS power autonomous AI agents" in Anthropic's financial services guide to building autonomous AI agents.

**Proprietary data.** Anthropic's Financial Analysis Solution (FAS), a foundation for building financial services agents, connects natively to Databricks, Snowflake and Box. These enterprise analytics connections open proprietary data lakes, financial models and internal research to agents.

**Deliverables.** FAS also includes Native Office Integration. Agents that use it can work directly on Excel models and generate PowerPoint presentations, which removes the manual transfer of data from AI insights into deliverables.

**Team structure.** Model Context Protocol (MCP) is the open framework that links agents to external tools, applications and data sources. The guide holds that MCP shows its true power when several specialized agents are orchestrated into collaborative networks, so an institution can form agent teams whose members each bring specific expertise.

**Change.** Requirements in financial analysis evolve rapidly with market conditions, and the guide says the model-driven architecture of the open source Strands Agents SDK particularly suits such work. A new regulation, market condition or investment strategy can be met by adjusting agent behavior without rebuilding infrastructure.

**Separation and access.** For production deployment on Amazon Bedrock AgentCore, the guide states that complete session isolation keeps agents handling different clients' data from ever intersecting. AgentCore also integrates with existing identity providers, which enables automated permission management aligned with institutional access controls.